**Why are customers emailing us an error code?**

*Our support inbox got a message from a customer quoting `user_profile_already_linked` after they tried Claude Platform OAuth linked billing. We never show that code in our UI. Where did they see it?*

It came from `auth.claude.com`. In the linked billing beta, when the person's Claude organization already has a connection to your app through another of your user profiles, `auth.claude.com` asks them to contact you and quote that error code. By the time the redirect reaches you, they have already been told this.

You can recognize this cause by an `error_description` beginning `This organization already has an active connection`. Prepare your support team to check the User profiles page for another profile of that customer showing as **Linked**.